**I'm new to the Zoom API and assumed every account gets the same requests-per-second allowance. Is that true?**

No. According to the meeting-automation guide in the partner-built Zoom plugin for Claude, the per-second limit depends on two things: the type of call, labeled Light or Heavy, and the Zoom plan, either Pro or Business+. Light API calls are limited to 30 per second on Pro and 80 per second on Business+. Heavy API calls are limited to 10 per second on Pro and 40 per second on Business+. The lowest figure listed is therefore 10 per second for Heavy calls on Pro, and the highest is 80 per second for Light calls on Business+.